**Who sets the beta header when the SDK resumes**

With automatic resuming configured on an Anthropic SDK client, the application doesn't add the `resumption-2026-10-08` header or enable resumption itself, because the SDK does both. The condition is that the call goes through the beta messages interface. That means `$client->beta->messages` in PHP, `client.beta().messages()` in Rust and Java, `client.Beta.Messages` in Go and C#, and `client.beta.messages` in Python and TypeScript. The feature switched on for those calls is Resumable Messages, the Claude API beta for continuing paused turns.